**Claude Platform on AWS and Claude Models on Google Cloud (Anthropic managed): the operator**

Claude Platform on AWS and Claude Models on Google Cloud (Anthropic managed) are two cloud platforms through which you can use Claude Managed Agents, in beta on both. On each of them, Anthropic operates the Managed Agents service. Amazon Bedrock works differently: there the service is operated by AWS.